**I've built integrations for years, and a live feed always beats a file drop. Surely the build-connector skill agrees?**

It doesn't. The build-connector skill in Anthropic's Small Business plugin states that "a daily CSV that always works beats a live API that breaks quarterly." Its argument rests on what the small business owner needs: the actual requirement is that their morning brief is right, not that the integration is elegant. A file that arrives dependably each day meets that requirement. The skill does acknowledge a limit, which is that a daily export cannot support anything needing same-hour data.